Priya manages a team of account reps who keep forgetting to run their prep tools before a busy morning. She wonders whether such tools can start on their own, without someone triggering them each time.

Anthropic's own sales team has an example. Jared Sires built a Sales plugin for that team in Claude Cowork. A plugin here is a package of skills and MCP connectors that anyone can install in minutes. According to Anthropic's June 5, 2026 article on his work, the package integrates with Cowork's scheduling feature, which lets reps queue skills to run automatically.

A rep therefore picks a skill and queues it through Cowork's scheduling feature, and it runs automatically. The plugin has 20-plus skills, including `/customer-context` for a 360-degree account view and `/pipeline-management` for at-risk deals.